**Q: What does Claude Code's `claude-api` skill say about refusals and billing these days? I also want my Managed Agents setup in version control.**

Claude Code 2.1.282 (September 24, 2026) updated the `claude-api` skill on both topics.

On refusals, the skill stated that mid-stream refusals, which come after output has begun streaming, bill at normal rates. It stated that pre-output refusals, which come before any output, count against rate limits. For how pre-output refusals are billed, it linked to the "How refusals are billed" docs.

On Managed Agents, the skill recommended `ant apply` for keeping Managed Agents resources as version-controlled files, which matches what you want.